**My manager wants one number for preserved-thinking breaks. Do I add the `model_binding_mismatch` entries to it?**

Report them on their own line. A `model_binding_mismatch` entry on an older model's turn means the Claude API conversation was routed to a model that cannot read the thinking blocks in it, so the API dropped them. The harness did nothing wrong. A prefix break is different: there the content before a thinking block was edited. Label the mismatch cases "reasoning lost by routing", give the conversations and turns affected, and show that beside the prefix-break count so the owner can decide. The remedy is a routing decision, such as switching models only at conversation boundaries. Editing the history is not the fix.